**Wiring probe versus engagement rate**

*Aren't these redundant? My Claude agent's memory feature passed the wiring check before the hill-climbing loop began, so measuring memory writes per round feels like testing the same thing twice.*

They answer different questions. The wiring probe runs before the eval hill-climbing loop starts and proves that the mechanism can work. The engagement rate, meaning how often the mechanism fired during a round, proves that it did work in that round. A passing probe tells you memory is capable of being written, but it says nothing about whether the agent wrote to it while round 5 was being scored. Keep the probe as the pre-loop check, and track the engagement rate as its own column, distinct from the score, in every round.